Helen, an executive assistant, gets a note from IT: a newer Claude model was added to the company gateway this morning. Her habit with any update is to sign out and back in, and she is about to do so.

She shouldn't. Her company connects Claude for Outlook through an LLM gateway that uses `gateway_api_format: anthropic`, and the add-in reads the gateway's model list each time the Claude pane loads. A change to that list needs no log-out, and logging out would delete her saved Outlook conversations, her writing style, and what Claude has learned about her writing.

Instead she closes the Claude pane, selects an email, and selects the Claude button again. If the gateway now lists the model and the model menu still doesn't appear, she restarts Outlook, or reloads the page when she is using Outlook on the web.